**Zoom Meeting SDK Web errors 3001 and 3610**

Errors 3001 (ERROR_NOT_EXIST) and 3610 (MEETING_NOT_EXIST_ALT) both mean "Meeting does not exist" in the Zoom Meeting SDK for Web. The Zoom plugin in Anthropic's knowledge-work-plugins repository attributes them to three common causes: a typo in the meeting number, a meeting that has been deleted, or confusion between Meeting ID and Meeting Number. On that last point its reference adds a note that the Meeting ID coming from the API and the Meeting Number displayed in the client are the same.